**Any shortcut for migrating code off Claude API version 2023-06-01?**

I'd rather not begin by combing through every call site myself. What's the lowest-effort route to `2026-10-21`?

**Answer:** Anthropic names this command as the easiest way to upgrade code from API version `2023-06-01` to `2026-10-21`:

```text
/claude-api api-version
```

The upgrade itself has three parts, whichever way you make the edits: switch to `2026-10-21` (through a new SDK version or the `anthropic-version` header), update the code for the breaking changes that affect you, and test against `2026-10-21` before releasing. One exception applies on Amazon Bedrock, where calls to Claude models numbered 4.6 or lower stay on their current API version until they move to a Claude 4.7 or later model.